`disableAllHooks` is the Claude Code setting that turns hooks off when set to `true` in a settings file. Claude Code reads the value that remains after settings precedence applies, which means a project's settings file can override the value in yours. Hooks configured in managed settings are an exception: they keep running unless `disableAllHooks` is also set in the managed settings.

```json
{ "disableAllHooks": true }
```